**Q: A colleague says the Funnel plugin for Claude is purely about past performance and has no forecasting tools. Is she right?**

She is mistaken. Funnel's listing in the Claude marketplace includes three tools with "forecast" in their names: `measurement_get_forecast_model_accuracy`, `measurement_list_forecast_channels` and `measurement_run_forecast_what_if`. Their names refer to the accuracy of a forecast model, to forecast channels and to a forecast what-if. Each of the three starts with the `measurement_` prefix, which 13 of the plugin's 24 tools share. Funnel, a cross-channel marketing analytics plugin, lists these forecasting tools alongside `measurement_get_performance_report` and a set of six media plan tools.